Two failing cases from a Claude-powered car-maintenance agent look identical on the scoreboard: both give the wrong tire pressure. In the first transcript, the agent hunts through its reference files, finds nothing for that vehicle and guesses. In the second, the right figure sits in a file that the agent never reached.

When a `/claude-api hillclimb` run (round-by-round tuning against a fixed eval) stalls, these cases go into different root-cause buckets, and the test is whether the needed fact exists in the artifact being tuned. The first is an artifact gap: the model never had the fact, the transcript shows guessing or searching, and adding content is the fix. The second is structural: the content exists but went unreached, so adding more of it won't help. That case needs reorganizing, such as splitting a monolith file or fixing the routing.